Token usage jumped at a CAD software company after an engineer turned the refactoring agent up to its strongest setting for every ticket. Jobs also began finishing much later. The agent runs on Claude Fable 5.2, and the setting is `effort`, the level that controls thinking, tool calls, turn time, and tokens.

Both top levels consume a lot. `xhigh` raised scores slightly on Anthropic's internal coding evaluations while using many more tokens. `max` has slow turns and uses many more tokens than `xhigh`.

The team should return routine tickets to `high`, the Claude API default, which provides most of the capability gain. `xhigh` belongs only on the hardest long-running coding and agentic work, such as a deep rework of the geometry engine, and only after the team has measured a gain on that kind of job with its own evals.